"Who approved this?" asks the lead of a mobile-app localization team, after an agent edited a strings file with nobody clicking anything. The developer opens the Claude Managed Agents `agent.tool_use` event for that edit and finds these fields:

```json
{
  "evaluated_permission": "allow",
  "evaluation": {
    "type": "auto",
    "evaluated_permission": { "type": "allow" }
  }
}
```

No person approved it. `evaluation.type` shows that the tool was under the `auto` permission policy, which lets the server evaluate each call. The nested `{"type": "allow"}`, together with the top-level `"allow"`, means that the server determined the call safe and it ran. There is no `reason_code`, because `auto` adds one for `ask` and `deny` outcomes.

Such a call runs before any person sees it, and its effects may not be reversible. If the lead wants to review edits beforehand, the `edit` tool needs the `always_ask` policy.